**Questions from a team deploying a Zoom Windows Meeting SDK app**

The answers below reflect the troubleshooting guide for SDK v6.7.2.26830 in the partner-built Zoom plugin (`anthropics/knowledge-work-plugins`).

*Can our pipeline sign every binary in the package?*
No. The guide marks eight SDK files as protected: `aomhost64.exe`, `zzhost.dll`, `zzplugin.dll`, `CptShare.dll`, `CptControl.exe`, `CptHost.exe`, `CptInstall.exe` and `CptService.exe`. They must not be re-signed.

*What happens if we sign them anyway?*
Running the SDK produces the file signing error, code `105035`. Adding a new signature triggers it just as re-signing does. The solution is to skip those files in build and deployment, and to visit the Zoom Developer Forum (devforum.zoom.us) if the error remains without any re-signing.

*Can the app join meetings without a token?*
Not from March 2, 2026, the date when anonymous joins stop being allowed and a valid OBF or ZAK token has to be provided. An earlier date, February 7, 2026, requires OBF tokens to be well-formed and unexpired.

*Which errors call for a retry?*
Two of the general network and server codes carry the advice to retry later: 5003 (30 seconds without a server response) and 103008 (server too busy). For 103037, too many requests are pending and the app should send them less often.

*Which ones mean we should check our own setup?*
Check the network adaptor on 5004, a DNS resolve failure. Check the network connection on 5, a failed data connection. Check the HTTP request configuration on 15, a create meeting command that failed to send.